Devon, a procurement specialist, notices an add-on in Claude that he never set up. Meanwhile the one his manager mentioned sits in a list, unused, and a third that he heard about in a meeting appears nowhere.

These are three normal states for plugins, the packages that add skills and other capabilities to Claude, in Claude Desktop for Claude for Government. A plugin that administrators set to install automatically is already installed, which explains the first. A plugin that they offer as a choice stays available until the user installs it, so Devon goes to **Plugins** in the sidebar, opens the second one, and clicks **Add**. For the third, he should ask his organization's owner, who is the contact when an expected plugin is missing.